**JetBrains plugin: where's the permission mode dropdown?**

Use the CLI controls. The Claude Code JetBrains plugin runs Claude Code in the IDE terminal, so permission modes, which decide what Claude can do without asking you, are switched the same way as on the command line.

During a session, press `Shift+Tab` to cycle through the modes; the status bar names the active one, such as `⏵⏵ accept edits on` or `⏸ plan mode on`. To begin in a particular mode, pass `--permission-mode` when you launch:

```bash
claude --permission-mode plan
```

As in the CLI, `dontAsk` never shows up in the `Shift+Tab` cycle, so set it with `--permission-mode dontAsk`.